A craft brewery's production planner runs on Claude Managed Agents (beta). When the agent hits a tank-scheduling conflict it cannot untangle, the developer pauses everything, pastes the transcript into another model, and copies its suggestion back by hand.

The advisor does this job inside the session. It is a model that the session's primary thread (the main agent's own conversation) can consult in the middle of a turn. It suits strategic guidance: planning an approach, getting unstuck, or reviewing work before the agent finishes. It is configured as the `advisor` member of the agent's `multiagent` block:

```python
multiagent={
    "type": "multiagent_20261001",
    "advisor": {"type": "enabled", "model": "claude-opus-5-6"},
}
```

That block is an argument to `client.beta.agents.create(...)` in the Python SDK, which sets the `managed-agents-2026-04-01` beta header automatically. Subagents cannot consult the advisor, and the advisor model must form a valid pair with the agent's own model.